Doing nothing is the recommended last step of a Claude Managed Agents run. The finished session, left where it is, remains the record a user consults in the Console session viewer when debugging. Only an explicit request from the user justifies cleanup, and both options in the beta SDK are one-way:

```
client.beta.sessions.archive(sessionId)
client.beta.sessions.delete(sessionId)
```

The first call makes the session read-only with no way to unarchive it, and the second removes it permanently.